**Writing the error branch for my refresh call. Which failures mean "keep the token and try again," and which mean "give up"? This is for login with Claude.**

Three outcomes call for a retry with the same `refresh_token`: no response at all, an HTTP 429, and any 5xx status. Before resending, wait at least as long as the `retry-after` header says, if one is present.

The retry can still end in `invalid_grant`. That happens when the earlier request completed on the server even though your app never saw the result. Each refresh replaces the token, so the one that you resent is no longer valid. At that point, sign the person in again.

Signing in with Claude is a Beta Service, and this behavior can change during the beta.